**Is there a scope I'm missing for deleting Cowork scheduled tasks?**

*My Compliance Access Key has `delete:compliance_user_data`. I deleted a classic project in our Claude Enterprise org, but its scheduled tasks are still there. Do I need another permission?*

A different scope won't help, because the Compliance API has no endpoint that deletes these tasks. Delete project doesn't remove the Cowork scheduled tasks in a classic project either, so what you're seeing is normal behavior rather than a failed call.

The user who owns a task can delete it in claude.ai. If you want those tasks gone, ask each task's owner to remove them there.